Bird's plugin for Claude, listed in the Claude marketplace, is described by Bird as going beyond sending. The listing states that Claude "doesn't just send through Bird — it can own the endpoints," meaning the addresses and numbers where communication starts and arrives. The first example Bird gives is email: Claude claims a durable email address for its agent in one call and then answers what arrives there.